Changing the scopes on a Zoom Phone app is not the end of the job, because the app then has to be installed or re-authorized. A developer should also verify that the required Phone scopes are present, that both the redirect URI and the allow list are exact and up to date, and that user/admin flows run through a General OAuth app. This guidance comes from the app and OAuth step of the Zoom Phone 5-Minute Preflight Runbook, kept in the Zoom plugin within Anthropic's knowledge-work-plugins repository.